**What can MCP Governance WG Leads do without asking anyone?**

Leads of the Model Context Protocol (MCP) Governance Working Group (WG) act autonomously in four areas:

- meeting logistics and scheduling
- the WG roadmap and review-queue submissions
- prioritising proposals within the WG
- editorial revisions to existing governance docs, such as typos, clarifications and link fixes

The fourth area carries a condition: the Leads must document their rationale for an editorial revision. That authority also stops at edits that leave meaning intact. A change to the meaning, scope or applicability of an existing rule is substantive and begins with WG consensus instead of a Lead's decision.